**My teammate forwarded a chart showing context management "saving 39%." What was being compared against what? I don't want to quote it without knowing the baseline.**

The baseline already had prompt caching and input trimming (image resizing and tool search) switched on. Anthropic ran a 20-issue triage agent job, plus a long variant of it, on Claude Sonnet 5 on August 19, 2026. It then added exactly one context lifecycle lever at a time: context editing, compaction, or a prune. Each setting got three runs, and the requests carried no thinking setting, so thinking stayed at the model's default. About 3 in 10 responses included thinking. Any change under 10% was counted as no change. The 39% figure belongs to the prune on the long variant, measured against that already-optimized baseline.